# Questions and Answers: Access to Claude Fable 5.1 and Claude Mythos 5.1

**Is Claude Mythos 5.1 more capable than Claude Fable 5.1?**
The two offer the same capabilities and share specifications and pricing. They differ in who may use them: Claude Mythos 5.1 goes only to organizations that Anthropic's verification programs have verified. The Cyber Verification Program is one such program.

**How does an organization request Claude Mythos 5.1?**
It can apply to whichever program covers its use case, or it can contact its account team at Anthropic, AWS, or Google Cloud.

**What do these models cost?**
Claude Fable 5.1 is billed at $10 per million tokens of input and $50 per million tokens of output, and Claude Mythos 5.1 carries the same prices. Batch API requests get a 50% discount on each side.

**Which ID selects Claude Fable 5.1 on AWS?**
That depends on the service. Amazon Bedrock uses `anthropic.claude-fable-5-1`, Amazon Bedrock (bedrock-runtime) uses `global.anthropic.claude-fable-5-1`, and Claude Platform on AWS uses `claude-fable-5-1`.

**And outside AWS?**
The unprefixed `claude-fable-5-1` serves on the Claude API, on Microsoft Foundry, and on Claude Models on Google Cloud in both its Google managed and Anthropic managed forms.

**Would Claude Fable 5.2 cost more?**
It costs less, at $8 for input and $40 for output per million tokens. Like Claude Fable 5.1, it has a 1M context window, 128K max output, always-on adaptive thinking, a default `effort` of `high`, and a June 2026 knowledge cutoff.

**How long will Claude Fable 5.1 remain available?**
Its status is Active (legacy), and the earliest date on which it can be retired is September 1, 2027.